Mei manages the budget for an internal tools group. Her Claude Code cost chart gives totals but doesn't name the skills, plugins or MCP servers behind the spend, so she can't tell which ones are expensive.

Claude Code hides those names in its OpenTelemetry data until `OTEL_LOG_TOOL_DETAILS=1` is set. With it on, the cost and token counters carry the agent, skill, plugin, and MCP server and tool names. So do the `api_request`, `api_error` and `api_refusal` events. `user_prompt` events add the verbatim `command_name` for custom, plugin and MCP commands.

Traces change as well. The `claude_code.tool` span picks up input-derived attributes such as `file_path`, and under detailed beta tracing it also carries `tool_input`. Because the flag exports tool arguments that may hold sensitive values, Mei has the backend filter or redact them as needed.